`Not run in /<name>` and `Ran anyway in /<name>` are lines that Claude Code prints when you type a skill's name in the terminal and a `PreSkillShellCommand` hook (v2.1.332 or later) is involved. The first reports an injected command, a shell command meant to run while the skill loads, that the hook blocked. The second reports one that ran after its hook failed or timed out. A blocked command in a skill named `hook-test` looks like this:

```text
Not run in /hook-test: echo 'rm -rf' (blocked by hook: Destructive command blocked by hook)
```